CMEK (customer-managed encryption keys) limits what passes between Anthropic and your cloud to data keys, the keys Anthropic uses to encrypt your stored data. Your own key stays inside your key management service (KMS) at all times, and Anthropic holds no copy of it. Your data does not make the trip in the other direction either: it is never sent to the KMS.